Three people run a neighborhood youth theater, and they assume Washington is where grant money comes from. Their treasurer doubts that so small a group can compete nationally and asks what exists closer to home.

The grant-rfp-writer skill in Anthropic's Small Business plugin lists two nearer options in its reference file `opportunity_sources.md`. The first is state and municipal portals, which the file describes as smaller, less competitive, and frequently a better fit for a small organization than federal money. The second is corporate and community foundations, which it describes as local giving programs that are often relationship-driven rather than competitive.

For the theater, that suggests searching the state's and city's portals for postings, and recognizing that with local corporate and community funders a relationship often counts for more than winning a contest.